Each night, a data-analytics vendor has Claude write SQL transformations, and each one is run against stored sample tables with known correct results. To be safe, the developer makes Claude work hard on every job, including easy ones, and the bill shows it.

Because the results can be checked, the cheapest policy on the Claude API is two passes. The effort parameter governs how much thinking, tool calling, and self-verification the model does. Run every task at a low effort setting, check the output, and re-run only the failures at a higher setting.

Two conditions apply. The check has to be a reliable failure signal, because a checker that passes bad SQL lets those failures through with no second attempt. Every first-pass failure also takes two runs' worth of wall-clock time, so the saving is paid for in latency on those jobs.